**Supported model IDs for compaction with preserved thinking**

Compaction with preserved thinking (beta header `compact-2026-09-04`) lets thinking blocks in the turns after an API-written summary remain valid. On Claude Platform it supports these model IDs, grouped by family:

* Fable: `claude-fable-5-2`, `claude-fable-5-1`
* Mythos: `claude-mythos-5-2`, `claude-mythos-5-1`
* Opus: `claude-opus-5-6`, `claude-opus-5-5`
* Sonnet: `claude-sonnet-5-6`, `claude-sonnet-5-5`
* Haiku: `claude-haiku-5-5`

Haiku is the only family with a single entry. The feature is in beta.